An IT manager at an engineering consultancy is choosing which document markings Claude should stay away from. He skips "Client Designs" on the theory that this marking already encrypts files, so Claude couldn't read them anyway.

That shortcut is unsafe. With sensitivity label blocking, in beta for Claude Enterprise plans, each Microsoft Purview label that encrypts content must be added to the list if it should be blocked. Encryption alone shouldn't be relied on to keep the content from Claude.

As an Owner or Primary Owner, he goes to Organization settings > Data and privacy, opens "Blocked sensitivity labels," clicks "Add labels," selects the encrypting label, and adds it. Sublabels are separate, so he selects those too. A tenant can block up to 48 labels across all connected Claude organizations, and changes usually reach the Microsoft 365 connector within 30 minutes.